# Endpoints and locations in Claude Code on Agent Platform

When Claude Code uses Claude through Google Cloud's Agent Platform (formerly Vertex AI), it needs a location to send requests to. Three kinds of endpoint are supported: global, multi-region and regional. One environment variable, `CLOUD_ML_REGION`, selects among them by the form of its value.

| Endpoint kind | Example value of `CLOUD_ML_REGION` |
|---|---|
| Global | `global` |
| Multi-region | `eu` or `us` |
| Regional | `us-east5` |

Note that `us` and `us-east5` are different kinds of location. The first is a multi-region location and the second is one specific region.

## From location to hostname

The variable holds a location name. Claude Code reads the value and selects the correct Agent Platform hostname for that form. Multi-region locations are covered by this selection, including the hosts `aiplatform.eu.rep.googleapis.com` and `aiplatform.us.rep.googleapis.com`. A user who wants the `eu` multi-region location therefore sets only this for the location:

```bash
export CLOUD_ML_REGION=eu
```

## Location and model availability

A supported endpoint does not guarantee a particular model. Which Claude models Agent Platform offers differs among specific regions, multi-region locations and global endpoints, so the location and the model have to be chosen as a pair. If the pair is unsupported, there are two ways out. One is to keep the model and switch `CLOUD_ML_REGION` to a location that supports it. The other is to keep the location and specify a model that is supported there.